**Two items for support: the request ID and `stop_details`**

The request ID identifies the Claude API call in question, and `stop_details` is a field in that call's response, one of the places to look when a response is still a refusal. These are the two items to send support for help with server-side fallback, the beta feature (`server-side-fallback-2026-07-01`) in which the API retries a refused request on another model. Take both from the same call, so that the `stop_details` value belongs to the request ID you report.